**Q: I figured each retry by the Anthropic SDK would get its own span, so I was counting spans to measure retries. The count never goes up. Why?**

Retries don't create extra SDK spans. One OpenTelemetry span from the anthropic SDK covers the whole API call, including any retries, so a `client.messages.create()` call in Python yields a single `anthropic.messages.create` CLIENT span whether or not the request was resent.

To find retried calls, look for the `http.request.resend_count` attribute, which appears when the SDK retried. Because the span wraps the entire call, its duration includes the retries as well, so check that attribute when a span looks unusually slow. SDK tracing is in beta, so span names and attributes can change between versions.